To list the Zoom Phone settings of an account through the Zoom API, an app uses a read scope under the `phone:` prefix. According to the Zoom plugin's granular-scopes reference, a file in Anthropic's knowledge-work-plugins repository that maps endpoints to granular OAuth scopes, that scope comes in two suffixed forms: `phone:read:list_account_settings:admin` or `phone:read:list_account_settings:master`.